**Does `invalid_request` from the Claude OAuth revocation endpoint always mean I built the call wrong?**

Not always. In Claude Platform OAuth (beta), `https://auth.claude.com/v1/oauth/revoke` uses `invalid_request` for two different situations.

The first is a parameter fault. The request must carry exactly one of `token`, `connection_id`, and `user_profile_id`, so sending none or more than one fails. A malformed ID or a credential in the URL query string fails the same way.

The second happens with a well-formed request: the user profile has too many connections for one request. The call might have ended some of them already. End the rest by sending each `connection_id` (an `ocon_` ID) in its own revocation request.